An engineering lead at an HR software startup must pick one AI model to build on, and she wants to see what criteria a peer company used. Fountain, a frontline workforce management platform, evaluated multiple AI models and selected Claude as the foundation for its AI-native strategy, according to Anthropic's case study. Fountain's team was particularly impressed by three things in Claude: reliable reasoning with low hallucination rates, a naturally helpful tone, and high context capacity for processing long hiring histories. These are the Fountain team's impressions, and the study ties them to no specific model version. Will Jensen, Fountain's Senior Director of Strategic Projects, said: "Claude models stood out to us because they align with how we think about trustworthy AI in frontline work."